# Test Review: Which Claude Price Ratios Are Safe to Assert in Python

A teammate added sanity tests for an internal table of Claude rates, in USD per million tokens (MTok). A cache read means reading a prompt prefix from the prompt cache. One test passes and the other fails.

```python
from math import isclose

RATES = {  # (base input, cache read, output)
    "Claude Fable 5.1":  (10, 0.25, 50),
    "Claude Fable 5":    (10, 1.00, 50),
    "Claude Sonnet 5.6": (2, 0.10, 10),
    "Claude Sonnet 5":   (2, 0.20, 10),
}

def test_output_ratio():
    for base, _, out in RATES.values():
        assert isclose(out, base * 5)

def test_cache_read_ratio():
    for base, read, _ in RATES.values():
        assert isclose(read, base * 0.1)
```

**`test_output_ratio`: keep it.** The 5-to-1 ratio of output to base input holds for all models in Anthropic's price list, including $8/$40 for Claude Fable 5.2, $4/$20 for Claude Opus 5.6 and $1/$5 for Claude Haiku 4.5.

**`test_cache_read_ratio`: the assertion is wrong and the data is right.** No single multiplier describes cache reads. Look it up by model:

```python
READ_MULTIPLIER = {
    "Claude Fable 5.2": 0.025, "Claude Mythos 5.2": 0.025,
    "Claude Fable 5.1": 0.025, "Claude Mythos 5.1": 0.025,
    "Claude Opus 5.6": 0.05, "Claude Opus 5.5": 0.05,
    "Claude Sonnet 5.6": 0.05, "Claude Sonnet 5.5": 0.05,
}

def test_cache_read_ratio():
    for name, (base, read, _) in RATES.items():
        assert isclose(read, base * READ_MULTIPLIER.get(name, 0.1))
```

**Don't merge rows that look alike.** Claude Sonnet 5.6, 5.5 and 5 agree on $2 input, $10 output, $2.50 for 5-minute cache writes and $4 for 1-hour writes, but reads cost $0.10 on 5.6 and 5.5 against $0.20 on Sonnet 5. Likewise, Fable 5.1 and Mythos 5.1 match Fable 5 and Mythos 5 at $10 input, $50 output, and $12.50 and $20 for writes, yet read at $0.25 instead of $1. The Mythos models have limited availability.